**Doesn't the server move files into sandboxes by itself on Kubernetes?**

*I assumed that on self-hosted Claude Managed Agents the server handles all file movement, so my sandbox pod spec wouldn't change. A colleague says the pods get bigger. Who's right?*

Your colleague is. When sandboxes run on Kubernetes, copying files in and out requires one extra container in every sandbox pod, and that container raises the pod's limits by 0.5 CPU and 128 MiB of memory. Copying is what puts attached files under `/mnt/session/uploads` and lets clients download what an agent writes under `/mnt/session/outputs`. On Kubernetes you turn it on separately from the Files API, which is in preview on self-hosted servers. On Docker Compose, copying starts as soon as the Files API is turned on.